A 400 `invalid_request_error` coming back from every Claude Compliance API endpoint you try can point to the version value in the request. All `/v1/compliance/*` endpoints answer this way when the version is blank or names a version that isn't available. The place to check is the `anthropic-version` header, which needs an available version, for example `2026-10-21`.